Leila's bakery opens a second location soon. One announcement feels thin to her, and she would rather have several days of posts that build up to opening morning. In the Antwork plugin for Claude, that job belongs to the `antwork-campaign` skill. The marketplace listing says to use it when a user wants to run a multi-post campaign or launch week through Antwork. It describes this as a sequence of posts spread over days that build toward a goal, and its example goals include a product launch, an event, a sale and an announcement. Leila's opening is an event and an announcement, so a campaign with the opening as its goal matches what she has in mind.